**We use all three big clouds. Is the access Anthropic gets from linking the same everywhere?**

It differs by cloud. The setup shown in Anthropic's Verification Portal grants the following:

- **AWS:** a role named `AnthropicVerification`. Its only permission is to read its own definition.
- **Google Cloud:** read-only access to the project's basic details and its IAM policy.
- **Microsoft Azure:** the Reader role on the subscription. That role can view the subscription's resources and settings, plus some data such as logs.

You can remove the access at any time by following **How to revoke** on the account's page in the portal. The account stays linked afterward, though an AWS account or Google Cloud project can't be refreshed until you grant the access again.